**Everything is pinned to exact versions, so my plugin should clear the Claude plugin directory with no human review, right?**

Not if it runs a package from a registry. A package launcher is a command that downloads a package and runs it, such as `npx` or `uv run`. The directory holds the plugin for a reviewer when a launcher runs a package pinned to an exact version, and also when `uv run` uses `--locked` or `--frozen`. The reason is that the package's own dependencies resolve at install time.

This hold applies even when the plugin meets every other check, and it appears as **Runs a pinned npx or uvx package**. Pinning is still required, because an unpinned launcher blocks the plugin.